The Webhooks 5-Minute Preflight Runbook in the Zoom plugin (partner-built, in Anthropic's knowledge-work-plugins repository) has eight numbered steps. The first five are confirmations, in this order: endpoint reachability, signature verification, URL validation handling, event subscription setup, and processing pattern. Steps six through eight are quick probes, a fast decision tree, and a retry and idempotency guardrail, where idempotency means that a handler is safe to re-run.